Holding a Business Associate Agreement (BAA) with Anthropic doesn't make every Claude Platform workspace suitable for protected health information (PHI). One service is outside the BAA's coverage and isn't HIPAA-eligible, so PHI must never be sent to a workspace that uses it. The ban holds equally when the company is passing the information along for a customer. That service is Enterprise Frontier Safeguards (EFS).